**I'm signed in with `ant` already. Can I reuse that login to POST a workload authorization grant credential over HTTP?**

Yes. `ant auth print-credentials --access-token` prints your CLI sign-in token, which goes in the `Authorization: Bearer` header. Any other supported credential works there too (Admin API keys aren't supported). Send `display_name` and an `auth` object to `POST /v1/vaults/{vault_id}/credentials`:

```bash
curl --fail-with-body -sS \
  https://api.anthropic.com/v1/vaults/vlt_011CZkZDLs7fYzm1hXNPeRjv/credentials \
  -H "Authorization: Bearer $(ant auth print-credentials --access-token)" \
  -H "anthropic-version: 2026-10-21" \
  -H "anthropic-beta: managed-agents-2026-04-01" \
  -H "content-type: application/json" \
  -d '{
    "display_name": "Tickets",
    "auth": {
      "type": "wag",
      "mcp_server_url": "https://mcp.example.com/mcp",
      "scope": "tickets:read"
    }
  }'
```

Substitute your own vault ID, server URL and scopes, and remove `scope` if you need none. This `wag` credential type belongs to workload authorization grants in Claude Managed Agents, a beta your organization must request.